**We clean up tool call arguments before storing them. The meaning is identical, so that's harmless for the Claude API, right?**

It is not harmless under preserved thinking. The prefix check, which confirms that the conversation before a replayed `thinking` block is unchanged, fails when an earlier `tool_use.input` comes back re-encoded or normalized. The diagnosis names this `tool_use_rewritten`, with kind `blocks_modified`.

Send `tool_use.input` back exactly as the API returned it. When your tool runner needs cleaned-up arguments, make a copy, normalize that copy, and use it only for executing the tool. The original stays in the history untouched. To find the cause, look for input normalizers and for `to_dict` calls applied to tool calls.